**`CLAUDE.md` and `.claude/rules/` in project cloud threads**

`CLAUDE.md`, `.claude/CLAUDE.md`, and `.claude/rules/` at a repository's root hold instructions that a cloud thread in a Claude Code project loads when it starts. The thread loads them from every repository added to the project. One exception applies: path-specific rules don't load at the start. A cloud thread is the cloud session Claude starts for a task, and Projects are in public beta on Pro, Max, Ultra, Team, and Enterprise plans.